**`Duration.ZERO` and other `read` values for streams in the Anthropic Java SDK**

`Duration.ZERO`, given to `Timeout.builder().read(...)`, means that a stream has no idle limit. The idle limit is how long a started Claude API stream may go without data before the Anthropic Java SDK fails it, and the default is 5 minutes. Other durations change the limit. The built `Timeout` is passed as the `timeout` of the streaming request. Separately, a `timeout` covering the whole request, such as `Duration.ofSeconds(30)`, ends any stream running past that time.

```java
Timeout.builder().read(Duration.ofMinutes(15)).build() // 15-minute idle limit
Timeout.builder().read(Duration.ZERO).build()          // no idle limit
```